**Claude Tag in the Anthropic Ruby SDK**

Claude Tag endpoints for Claude Enterprise organizations were added to the Anthropic Ruby SDK in version 2.3.0 (2026-10-23). Version 2.8.0 (2026-11-10) added `reply_mode` to Claude Tag Slack channel settings and put Claude Tag metrics into the analytics summaries and users reports. Version 2.9.0 (2026-11-16) added Update Bundle, which sets a Claude Tag Bundle's instructions, and began returning instructions on Bundle.